# Questions and Answers: Extracting Text and Tables in JavaScript and Python

These answers follow REFERENCE.md, the advanced reference for the pdf skill in Anthropic's anthropics/skills repository.

**How do I collect all the text of a PDF in JavaScript?**
Use pdfjs-dist, the package for Mozilla's PDF.js. Call `pdfjsLib.getDocument('document.pdf')` and await the `.promise` of the loading task it returns. Then run a loop from page 1 through `pdf.numPages`, fetch each page with `pdf.getPage(i)`, await `page.getTextContent()`, and join the `item.str` values of its items with a space between them.

**How do I see individual characters in Python?**
pdfplumber exposes every character on a page through `page.chars`. Each entry holds `text` and coordinates such as `x0` and `y0`.

```python
import pdfplumber

with pdfplumber.open("document.pdf") as pdf:
    page = pdf.pages[0]
    chars = page.chars
    for char in chars[:10]:
        print(f"Char: '{char['text']}' at x:{char['x0']:.1f} y:{char['y0']:.1f}")
```

**Can pdfplumber read just one region of a page?**
Yes. The call `page.within_bbox((100, 100, 400, 200)).extract_text()` returns only the text inside that bounding box, whose four numbers mean left, top, right and bottom.

**What does the skill do for tables with complex layouts?**
It builds a `table_settings` dictionary and passes it to `page.extract_tables(table_settings)`. The entries are `"vertical_strategy": "lines"`, `"horizontal_strategy": "lines"`, `"snap_tolerance": 3` and `"intersection_tolerance": 15`.

**How can I check table extraction by eye?**
Render the page with `page.to_image(resolution=150)` and save the result. The skill's example names that image `debug_layout.png`.